**Artifacts not imported yet** is a list that can appear on the last screen after a user imports an export zip file into Claude Desktop on third-party (3P). It shows designs and slide decks for which the sessions they were made in weren't imported. The fix is to import the same file again and, where the import asks how far back to include sessions, to include those sessions.